**Decision guide: is offering Enterprise Frontier Safeguards to customers the right route?**

Enterprise Frontier Safeguards (EFS) sends safety data from Claude requests to a bucket that you or your customer holds. Offering it to customers is a beta capability. Work through these questions before starting any setup.

*Whose traffic is it?* If the Claude usage is your own team's work, get EFS for your internal organization. The route for offering EFS to customers covers what differs for your customers' traffic.

*Which terms did you accept?* A company that accepted only the zero data retention (ZDR) terms, and not the EFS terms, follows the User profiles guide instead.

*Do your customers want what EFS provides?* It fits when they ask for models that require 30-day data retention, want a say in who holds their safety data, or want your team or theirs to review what safety monitoring finds in place of Anthropic's team.

*Is your company approved?* Offering EFS takes Anthropic's approval. Raise it with your Anthropic account team, or with the Anthropic sales team if you have no account team. When your company isn't yet approved to use EFS itself, apply for EFS first.

*Where do you run Claude?* Amazon Bedrock has a separate process that covers both applying and setting up. Claude Models on Google Cloud (Google managed) has Google Cloud setup steps for platforms, which take the place of the standard setup steps.